The file `presentation_prompts.md` is a reference document of the math-olympiad skill in Anthropic's claude-plugins-official GitHub repository. It supports the presentation pass, in which a fresh agent takes a proof already verified correct and looks for the cleanest way to write it. Under the heading "Anti-Patterns to Catch", the file lists seven faults that this presentation agent should flag and fix: discovery-order exposition, overkill constructions, proof by intimidation, unnecessary generality, orphan lemmas, unlabeled case splits and missing signposts.